Zoom AI Companion features, such as Smart Summary and AI Query, have three prerequisites in the Zoom Meeting SDK for Windows, as listed by the Zoom plugin in Anthropic's knowledge-work-plugins repository:

1. The feature is enabled in Zoom account settings.
2. The user has host privileges, which are needed for starting features.
3. The meeting is in progress, with status `MEETING_STATUS_INMEETING`.

The first condition concerns the account, the second concerns the user's role, and the third concerns the state of the meeting.